**`settingSources` and CLAUDE.md loading in the Claude Agent SDK**

`settingSources` (TypeScript), spelled `setting_sources` in Python, is the Claude Agent SDK option that decides which CLAUDE.md files get loaded. CLAUDE.md is the file that gives Claude persistent project context and instructions. The list has to include the level where the file is kept, so a project-level CLAUDE.md needs `"project"`:

```typescript
settingSources: ["project"]
```

```python
setting_sources=["project"]
```

An empty `settingSources` array means CLAUDE.md is not loaded. Default `query()` options already enable the project and user sources, so the list matters when you set it explicitly.